**Creating an agent and memory on Amazon Bedrock with Terraform**

To create an agent, a memory store, and a memory on Amazon Bedrock with the Anthropic Terraform provider, a user supplies AWS credentials and three variables: `aws_account_id`, `aws_region`, and `agent_role_arn`. These variables take the place of `organization_id`. The configuration that does this belongs to the Claude Managed Agents examples in anthropics/terraform-provider-anthropic and is named `bedrock`, with the path `examples/managed-agents/bedrock/`.